A computer use `tool_result` can be rejected by the Claude API even when its `tool_use_id` is correct. Two causes concern the toolset label: leaving it off, or giving a value that differs from the one on the `tool_use` block. For calls to `computer_toolset_20260801` members such as `left_click` or `screenshot`, the fix is to echo `"toolset_name": "computer"` on each result.